**The `ui.fault` event in Claude Code mods**

`ui.fault` is the event that a Claude Code mod's hooks receive when the file run by a `Client` element fails to load, draw, or run. A `Client` is a region drawn by a second file of the mod. If the mod handles `ui.fault`, Claude Code then draws the render site again; a render site is a place where a mod can draw, such as a pane or the band above the prompt. The event requires Claude Code v2.1.289 or later.